**What leaders gain when a team shares plugins**

Much of Amara's week as chief of staff goes to reminding people in marketing, product and finance to follow agreed procedures. She asks whether giving Claude each department's way of working would change that.

Anthropic's knowledge-work-plugins README makes a claim on this point. A plugin bundles skills, connectors, slash commands and sub-agents for a job function, and according to the README, as a team builds and shares plugins, Claude becomes "a cross-functional expert." The reason it gives is that the context the team defines gets baked into every relevant interaction. The stated result is that leaders and admins can spend less time enforcing processes and more time improving them.

The work behind this is concrete: each department puts its terminology, org structure and processes into skill files, modifies skill instructions to match its real practice, and shares the plugin.